**Q: I put `ENABLE_BETA_TRACING_DETAILED=1` in my project settings, but no hook spans appear in Claude Code's traces. What's missing?**

The `claude_code.hook` span appears only under detailed beta tracing, which needs both `ENABLE_BETA_TRACING_DETAILED=1` and `BETA_TRACING_ENDPOINT`. Project and local settings ignore both variables, so set them in your shell, user settings or managed settings. The pair also changes where your logs and traces go.

Session type matters too. Interactive CLI sessions require your organization to be allowlisted for the feature, while Agent SDK sessions and non-interactive `-p` sessions don't.

Use `ENABLE_BETA_TRACING_DETAILED` only for debugging, never in production. Detailed beta tracing exports a high volume of data, and its content attributes aren't part of the stable span schema.